The moment a response starts is when the Claude API caches a prefix that it has not found in the cache. Before that, with prompt caching enabled, it checks whether the prefix up to the cache breakpoint is stored from a recent query; finding nothing, it processes the whole prompt. That path is a cache miss. When the check does find the prefix, the stored version is used, the request takes less processing time and costs less, and the result is a cache hit.